The three model fields in Anthropic's commerce-agents repository share a single client. Each role config has `model` and `memory_model`, and the merchant config adds `analysis_model`:

```
model
memory_model
analysis_model
```

Because every one of them goes through that same client, all three models must exist on whichever platform the client targets.